`banned`, `restricted`, and `unrestricted` are the values of `enforcement_status` on a Claude API user profile, a field that condenses the profile's open enforcement actions (Anthropic's restrictions and bans). An open ban gives `banned`. Any other open action gives `restricted`. With no action open, the value is `unrestricted`. If some other value appears, treat it as `restricted`.